OkHttp is not on the approved-library list of a radio station's playout software, whose Java developers want Claude to write track introductions. They already maintain their own HTTP layer and would like Claude requests to travel over it.

The Anthropic Java SDK is split so that this works. Its `anthropic-java-core` artifact holds the core logic, has no OkHttp dependency, and exposes client implementations that run on any HTTP client. The change takes three steps:

1. Remove `anthropic-java` from the build and depend on `anthropic-java-core` in its place.
2. Write a class implementing the SDK's `HttpClient` interface, backed by the station's HTTP layer.
3. Use that class to construct `AnthropicClientImpl`, or `AnthropicClientAsyncImpl` for asynchronous calls.

`AnthropicOkHttpClient` belongs to `anthropic-java-client-okhttp`, so code that used it switches to these constructors.